**What a repeated query did to cache writes and reads**

Cache writes fell from 38,728 tokens to 659 and cache reads rose from 66,272 to 95,025 when one Claude Agent SDK (Python) query was repeated with unchanged `ClaudeAgentOptions` in a fresh `ClaudeSDKClient`. Meanwhile `input_tokens` held at 4. The writes were reported as `cache_creation_input_tokens` and the reads as `cache_read_input_tokens`. Reads appeared even on the first pass because previous calls sharing the same options had populated the cache. These figures came from the expense-approval agent in the Claude Cookbook notebook of March 9, 2026, titled "Migrating from the OpenAI Agents SDK".